A greenhouse-monitoring agent loses access to its sensor tools a few times a week. The on-call developer rotates the token each time, without knowing whether the token was ever the problem.

The error type tells him. In Claude Managed Agents (beta), trouble with a Model Context Protocol (MCP) server surfaces as a `session.error` event. When its type is `mcp_connection_failed_error`, there are two possible explanations. Either the server could not be reached, because of a network error, a timeout, or an HTTP failure unrelated to authentication, or the organization has turned off the MCP connector. Credential problems have their own type, `mcp_authentication_failed_error`.

On seeing `mcp_connection_failed_error`, he should use the event's `mcp_server_name` to find the server and check its availability, then ask an organization admin whether the connector was turned off in the Claude Console. That Console setting does not exist on Amazon Bedrock.